The architecture in the UI State and Components Specification, designed for the email-agent demo in anthropics/claude-agent-sdk-demos, puts UI state (persistent, structured application data) in a database at the center. On the read side are the components of the user interface, such as a chart, a table or a timeline. On the write side are three sources of change: actions, listeners and component lifecycle code.